**The `limit` parameter on Compliance API Activity Feed requests**

`limit` sets how many activities you ask for in one page of the Compliance API Activity Feed, but a page can come back with fewer. Anthropic's release notes for December 8, 2026 flagged this and told clients to keep paging until `has_more` is `false`. Page size therefore says nothing about whether activities remain. Only `has_more` tells you that the feed is finished.